**What happens to our Chat-only users when our Claude Enterprise contract renews? Do I need to migrate them?**

The change is automatic. If your usage-based Claude Enterprise plan has two seat types, Chat and Chat + Claude Code, it transitions at your next contract renewal to the single Enterprise seat model. All users move, whichever seat they hold now, onto the all-inclusive Enterprise seat, which is priced per user per month and includes Claude Code access. People who had Chat seats therefore end up on a seat with Claude Code. The seat fee covers access only, and usage is billed separately at standard API rates. Your current seats and pricing hold until renewal.